**Security profiles for Claude Desktop on 3P**

A security profile is a set of configuration keys that gives an administrator a starting point for Claude Desktop on third-party (3P). Three are recommended: Standard, Restricted and Locked down. None of them is a built-in preset that the app switches on by name. Each is an example, so the administrator changes the values to suit the environment. The profiles also leave out the inference-provider keys, and the administrator adds the ones for their own cloud to whichever profile they pick.